**One contract, two consumers: the shared package in Canopy**

The Canopy build plan (`prompts/canopy/BUILD_PLAN.md` in Anthropic's archived riv2025-long-horizon-coding-agent-demo repository) has the frontend and backend of its project management app draw their types from a single package, `@canopy/shared`. That package depends on zod and contains three kinds of material. Zod schemas sit in `src/schemas/`, with files for common, project, issue, sprint, board, comment and search. A route map in `endpoints.ts` types each request and response. The file `types.ts` holds types derived with `z.infer<>`, and the plan says these are never to be written by hand.

For the imports to work, the root `package.json` must define workspaces so that `@canopy/shared` resolves correctly from `frontend/` and `backend/`. The plan gives this example:

```json
{
  "name": "canopy",
  "private": true,
  "workspaces": ["shared", "backend", "frontend", "infrastructure", "e2e"]
}
```

Both consuming workspaces then declare the dependency `"@canopy/shared": "workspace:*"` in their own `package.json`.

On the server side, the schemas are used for validation. Requests enter through `index.ts`, the Lambda entry point that serves as router, and the handler files cover projects, issues, sprints, boards, comments and search. A separate `lib/db.ts` provides the DynamoDB client and table helpers.

The browser side uses the route map. The frontend's `api/client.ts` is a typed wrapper around fetch built on the endpoints from `@canopy/shared`. Above it are React Query hooks that wrap the client, and above those are the UI components that consume the typed hooks.